Heavy document loads were a close second to communications drafting as a trigger for converting Claude skeptics at Jamf, the company that manages and secures Apple devices. Anthropic's case study of Jamf's Claude Enterprise rollout reports that when employees who handled compliance reviews or policy research saw Claude process a 40-page document in seconds, the conversation shifted quickly.